Priya runs a small catering business and has Claude in her team's workspace. When she wants a clean start, she types long requests such as "please forget everything and begin again," and Claude treats each one as a normal message to answer. She wants a way to trigger a specific action.

Claude Tag has commands for this. A command is `@Claude` followed immediately by one of a few exact words that start with `!`. Claude matches the message against that word and runs a fixed action instead of starting a normal turn. For a fresh session, Priya sends:

```text
@Claude !restart
```

The word must be exact and must come right after the mention, and `!restart` has to stand alone. To see which commands her workspace supports, she can send `@Claude !help`.